**Q: I just installed the code-modernization plugin from anthropics/claude-plugins-official and I want to go step by step. Is there something I should run before the analysis commands?**

Yes, run `modernize-preflight` first. It checks the environment, records where your code lives, and tells you what to fix before any other modernization command runs into it. Its arguments are:

```
<system> [target-stack] [--source <path>]
```

`<system>` names the system being checked, the optional `target-stack` is the technology you want to move to, and `--source` points at the directory holding the code. The command tells Claude that a target-stack value beginning with `--` is a flag and should not be read as a stack name.